After receiving an error from a function it called, Claude will make a second attempt at the call, according to the Claude with Amazon Bedrock course. Anyone writing tool functions (the code Claude runs through tool use to get additional information) should plan for that retry. The practice that follows from it is to return meaningful errors from each tool function.